**Q: How does launch-your-agent actually get the agent to write to the outbox instead of trying to send things? Is there a lot of setup?**

Very little. Anthropic's launch-your-agent skill for Claude Managed Agents configures its outbox mock, in which the agent saves would-be actions as JSON files rather than performing them, with two pieces. The first is a single line in the system prompt, where X stands for the thing being mocked:

```
You cannot send/post X directly yet. For each action you would take, write the exact payload to the outbox instead.
```

The second is a rubric criterion, a check used when grading the agent's work, stating that every outbox payload is complete and matches the schema for that action.